# Annotated Reference: The Arguments of `sessions.create`

Each argument of `client.beta.sessions.create`, the Python SDK call that starts a Claude Managed Agents session, points at something prepared beforehand or sets an option for the run. The annotations below trace where each value originates.

| Argument | Example value | What it supplies |
|---|---|---|
| `agent` | `agent.id` | An agent created earlier |
| `environment_id` | `environment.id` | An environment created earlier |
| `async_tools` | `{"type": "enabled"}` | A literal setting |
| `resources` | `[{"type": "file", "file_id": file.id, "mount_path": "/data.csv"}]` | Uploaded files to mount |
| `vault_ids` | `[vault.id]` | Vaults with MCP credentials |

**Where `file.id` comes from.** It is returned by an upload. Open the file with mode `"rb"` so that it is read as binary, then hand the file object to the beta files API:

```python
with open("data.csv", "rb") as f:
    file = client.beta.files.upload(file=f)
```

The `resources` entry then makes that upload available inside the session, at the location given by `mount_path`.

**What `vault_ids` does.** A vault stores credentials. When the agent uses MCP servers, the session is where their credentials are supplied: the listed vaults, one or several, contain credentials for those servers' URLs.

**Looking the session up later.** Session IDs look like `sesn_011CZxAbc123Def456`. Passing one to `retrieve` returns the details, among them the current status and the usage. The `list` method enumerates sessions.

```python
session = client.beta.sessions.retrieve(session_id=session.id)
print(session.status, session.usage)

sessions = client.beta.sessions.list()
```